Bus timetables arrive as messy emails at a regional transit app, and its parser asks a Claude Mythos model to return them in a guaranteed shape. The organization is preparing to bring its own encryption key, and the developer wants to know whether the parser will keep working.

The guaranteed shape comes from structured outputs, a feature that includes setting `strict: true` on tools. In an organization that uses customer-managed encryption keys (CMEK) on Claude Platform, structured outputs are turned off for Claude Fable and Claude Mythos models. The parser is affected whether it relies on structured outputs directly or on a strict tool.

To keep structured outputs under CMEK, the developer needs to move the parser to a model outside those two families. With other models, the data that structured outputs store at rest is encrypted with the customer's key.